**One response from several Claude requests**

A paused and resumed Claude turn can reach the application as a single response, streamed without the pre-pause output showing up twice. The Anthropic SDK turns on Resumable Messages (beta) and adds the beta header itself. This applies to calls through the beta messages path: `$client->beta->messages` in PHP, `client.beta().messages()` in Java and Rust, `client.Beta.Messages` in C# and Go, and `client.beta.messages` in Python. The piece responsible is the auto-resume helper passed at client creation, called `BetaAutoResumeMiddleware` in the Python SDK.